A conversation total can miss some chats when Chat and Cowork unified, which places Cowork's features inside claude.ai chat, is turned on. If every message in a chat is counted in `sessions.message_count` on a given day, that chat may be absent from the day's `distinct_conversation_count` under `chat_cowork_unified_metrics.chat`. This applies to List User Activity (`GET /v1/organizations/analytics/users`), used by Claude Enterprise organizations with a `read:analytics` key. Date-range requests make the figure an estimate, typically within 2%, and an aggregated row shows null if the distinct count cannot be computed.